**How do I tell harmless quirks from real failures when setting up Claude Platform on AWS? I don't want to open a ticket over nothing.**

Three symptoms call only for patience or a dismissal:

* **A motionless banner.** While AWS provisions your account, the page shows a static **Sign-up in progress** banner with no progress bar. Sign-up takes a few minutes.
* **"Not found" while signing in.** This message might show briefly during the redirect, and you can dismiss it.
* **An empty Usage page.** After your first API call, usage data can take a few minutes to appear in the Claude Console.

An API error saying that outbound web identity federation is disabled does need action: enable federation once for the AWS account.